**Sending a session's requests to a different server**

An agent proxy rule in Claude Code can direct a session's allowed outbound requests to a chosen server instead of the host named in each request. That server is called an agent proxy destination. Creating or deleting a Claude Code agent is logged in the Claude API's `GET /v1/compliance/activities` as `ccr_agent_created` or `ccr_agent_deleted`, while adding or removing a destination has its own Compliance API types, `ccr_agent_proxy_destination_created` and `ccr_agent_proxy_destination_deleted`.